**Q: I keep seeing the word "watch" around Claude Code's `/ship` command. What is it, and how would I know if one failed to begin?**

A watch is Claude's ongoing work on your pull request. It starts in one of two ways: after the review that `/ship` runs on your change, or when you type `/steward`, which starts a watch on a pull request that's already open.

In some cases no watch starts, and Claude says why. Look for a message that contains one of these:

* `/steward didn't start.`
* `I can't watch`
* `is running on pull request`

Fix the cause that Claude gives before you type `/ship` or `/steward` again.